On Claude Managed Agents on Amazon Bedrock, `terraform destroy` has these effects on the Anthropic Terraform provider's beta resources:

| Resource | Result |
| --- | --- |
| `anthropic_beta_bedrock_agent` | Archived permanently |
| `anthropic_beta_bedrock_memory_store` | Deleted |
| `anthropic_beta_bedrock_memory` | Deleted |

Agents and memory stores have deletion protection. While their `deletion_protection` argument is on, the provider stops with an error and doesn't destroy them.